Assembling a capital stack, the combination of funding sources that pays for a project, is easier with a way to search programs by full text, narrow them with filters, and get recommendations based on a profile. Maryland Community Compass offers those three aids in its Find Funding feature. For Claude, the platform's MCP server lists `search_funding`, `recommend_programs`, and `get_program_details` among its read-only tools that relate to funding.